**Q: I'm new to the clinical-trial-protocol skill from anthropics/healthcare. I answered its opening questions about my drug, and I assume those answers get saved to a file somewhere so later steps can use them. Is that right?**

Yes. The initialization step of the clinical-trial-protocol skill tells Claude to write your answers to `waypoints/intervention_metadata.json`. It is a small JSON file, about 1KB, and it is the file that this step creates. The skill calls it a waypoint file. It holds the intervention metadata, meaning the information collected about the device or drug under study, and all subsequent steps of the skill use it as they develop the protocol.